Service accounts in a workspace are represented in the Anthropic Go SDK by `anthropic.BetaServiceAccountWorkspaceMember`. A POST to /v1/organizations/workspaces/{workspace_id}/service_accounts adds one and gives back a pointer to that type. A GET on the same URL lists them inside a `*pagination.PageCursor`. The beta methods behind these requests are `Add` and `List` on `client.Beta.Organization.Workspaces.ServiceAccounts`, which take `anthropic.BetaOrganizationWorkspaceServiceAccountAddParams` and `anthropic.BetaOrganizationWorkspaceServiceAccountListParams` after the workspace ID.

```go
// params is an anthropic.BetaOrganizationWorkspaceServiceAccountAddParams
added, err := client.Beta.Organization.Workspaces.ServiceAccounts.Add(ctx, workspaceID, params)
page, err := client.Beta.Organization.Workspaces.ServiceAccounts.List(ctx, workspaceID, anthropic.BetaOrganizationWorkspaceServiceAccountListParams{})
```